Link Opportunities from Ahrefs Site Audit can be reviewed by checking their relevance and their canonical destination. Ahrefs Skills - Automations.app, a Claude marketplace plugin that offers read-only Agent Skills for Ahrefs SEO research, includes a skill that applies both checks in its review. It goes by the name `ahrefs-internal-links`.